**Q: Database backup restored on Monday, self-hosted Claude Managed Agents looks healthy. Earliest day to turn idle cleanup back on?**

Count your usual idle limit from the restore. With a limit of 7 days, which is the Docker Compose default, that means no sooner than the following Monday. Idle cleanup removes a session's `/workspace` files after the session has been idle for a set time, and after any restore it can remove files that you still need.

Check your release too. If the deployment now runs 0.17.x or earlier, waiting out the limit isn't enough, and cleanup stays off until you upgrade again. When neither condition applies, copy the files that you want to keep first, because sessions past the limit can lose them within minutes.